Telling a text block from a tool call in a Claude response takes one extra step in Go. The Anthropic Go SDK represents every element of `resp.Content` as the same flattened struct, `ContentBlockUnion`. To act on a block as an `anthropic.TextBlock` or an `anthropic.ToolUseBlock`, you type-switch or type-assert on the variant, which you obtain by calling `AsAny()` on the block.

```go
for _, block := range resp.Content {
    switch variant := block.AsAny().(type) {
    case anthropic.TextBlock:
        fmt.Println(variant.Text)
    case anthropic.ToolUseBlock:
        fmt.Println(variant.JSON.Input.Raw())
    }
}
```